A 429 error of type `rate_limit_error` could, as of August 11, 2025, follow a sharp increase in Claude API usage. Anthropic's release note for that day said that some customers might encounter it, and gave acceleration limits on the API as the cause. The error code was a change from earlier behavior: previously, similar scenarios had produced 529 errors of type `overloaded_error`.